# Troubleshooting: things Claude Code doesn't find or doesn't load

**An MCP server offers fewer tools than expected.**
Open `/mcp`. Claude Code 2.1.323 (November 12, 2026) improved that view to report how many of a server's tools were left out because the API would reject their input schema, the definition of the arguments a tool accepts. It also gives the reason.

**A skill under `~/.claude/plugins` stopped appearing.**
This can be intended behavior. Version 2.1.321 (November 9, 2026) changed nested skill loading so that `.claude/skills` folders located inside `~/.claude/plugins` are no longer loaded when Claude works on files there.

**On Windows, Claude Code no longer finds git, or finds a different copy.**
Check where the program sits on PATH. Version 2.1.321 changed the search for programs that Claude Code starts itself, git among them. Three kinds of location are skipped: relative PATH entries, UNC entries (network paths of the form `\\server\share`), and links onto a network share. A git reachable only through one of these is passed over. The same change made Claude Code pick up PATH changes from settings.

**On Linux, home directories are automounted.**
autofs mounts folders on demand from a map. Version 2.1.323 improved start-up for machines where `/home` is an autofs map, by no longer looking up files in `/home` itself. If the root of your map lies deeper than one folder below `/`, set the environment variable `CLAUDE_CODE_AUTOMOUNT_ROOTS`.

For any of these entries, run `claude --version` first to see whether your installation includes the change.